**Briefing: The Claude Opus 4.5 Migration Plugin**

Claude Opus 4.5 Migration is a plugin listed in the Claude marketplace on claude.com, at the address https://claude.com/marketplace/plugins/claude-opus-4-5-migration. Its listing carries the label "Anthropic verified" and describes the plugin's job in one sentence: "Migrate your code and prompts from Sonnet 4.x and Opus 4.1 to Opus 4.5."

That sentence settles three things about the plugin.

**What it migrates.** Two kinds of material are named, code and prompts. Migration here means moving that material from one Claude model to another.

**Where the migration starts.** Two starting points are named. One is Sonnet 4.x, and the other is Opus 4.1. The first is written with an "x" in place of a specific minor version number, while the second is a single numbered version. One starting point is a Sonnet model and the other is an Opus model.

**Where the migration ends.** The destination is Opus 4.5 in both cases, and the plugin takes its name from that model. Code and prompts written for Sonnet 4.x move to Opus 4.5, and so do code and prompts written for Opus 4.1.